**Since a one-to-one DM with Claude Tag runs on my own claude.ai account, a pull request opened from there should show me as the author, right?**

That's a reasonable guess, but authorship doesn't change in a DM. A pull request that Claude Tag opens from a one-to-one Slack DM is authored by the Claude GitHub App, exactly as it is when the request comes from a channel. What your account determines is reach: the DM session can only work with repositories that are connected on your own account. If a repository isn't connected there, Claude can't work with it from your DM. This applies to DMs between `@Claude` and a user who has connected a Claude account.